The Claude widget in Claude for iOS provides quick access to chat and voice features from the Home Screen or Today View, on iOS 18 and above. It has three buttons. The chat button starts a new conversation with Claude. The microphone button instantly opens the app in dictation mode, so the user can begin speaking right away. The camera button takes a photo and shares it with Claude for analysis. Interactions started through the widget count toward the usage limit.